**Decision guide: choosing a skill in the Antwork plugin for Claude**

The Antwork plugin in the Claude marketplace handles social-media work through several skills, each described for a different kind of request. The questions below match a need to a skill.

**Is the problem deciding what to post?** Choose `antwork-ideas`. It supplies content ideas, hooks or angles for social posts, and it grounds them in what has actually worked for the user's account instead of brainstorming generically.

**Does a week or month need filling?** That job belongs to `antwork-calendar`, which plans and batch-schedules a content calendar through Antwork. It places posts across accounts and spaces them at the workspace's preferred times.

**Do the posts lead toward one goal?** A product launch, an event, a sale or an announcement calls for `antwork-campaign`. This skill runs a multi-post campaign or launch week, meaning a sequence of posts spread over days that build toward the goal. The calendar skill is defined by the period that it fills, while the campaign skill is defined by the goal.

**Is the question how published content is doing?** Use `antwork-analytics`. It covers pulling engagement metrics, ranking top posts, spotting per-platform trends and comparing time periods.

**Does the work take several steps?** The skill named simply `antwork` is the router for the Antwork social-media toolkit. It is meant for multi-step Antwork workflows run through the plugin's MCP (Model Context Protocol) connector, such as a content calendar, a campaign, or repurposing one piece across platforms.